**Handling `cmek_key_unreachable` in two steps**

`cmek_key_unreachable` means Anthropic couldn't reach the workspace's customer-managed encryption key (CMEK), and Claude Platform returns it with status 503. Step one is to retry the request shortly. Step two applies only if the error continues: check that the key is available in your key management service, or contact Anthropic support.